A school-timetabling vendor reapplies its Claude organization settings from an unattended job. The job resends every field for each machine identity, including the role of one that is already an administrator, and that step does not go through.

The job uses a federated token from Workload Identity Federation (WIF), which acts as a service account, a non-human identity. In the Admin API, a federated token cannot set `organization_role` to `admin` on a new or existing service account, even one that already holds `admin`. Setting that role takes the Claude Console or an interactive token, which comes from a person's own login with the `org:admin` scope and acts as a user. A federated token also cannot invite, change, or remove the organization's admins. The vendor takes the `admin` role assignment out of the job and has an administrator set it interactively or in the Console.